**Changing a network rule without recreating it**

An engineer at a freight logistics company maintains rules for which carrier websites Claude may reach from Slack. Whenever a rule needs adjusting, her script deletes it and adds a new one.

The Claude Tag API, in beta and available only to Claude Enterprise organizations, can edit the rule in place. Such a rule is a domain entry in a Bundle. Its `match` object selects requests, and its `action` object is `{"type": "allow"}` or `{"type": "block"}`. An update accepts `match`, `action`, or both, and returns the updated entry:

```
POST https://api.anthropic.com/v1/organizations/claude_tag/bundles/{bundle_id}/domains/{domain_id}
```

She sends an Enterprise Admin API key and the Claude Tag API headers; the beta header value is `experimental-claude-tag-2026-10-21`. If she switches between allow and block, the same request also needs `ports`, `methods`, and `path_patterns` inside `match`.